A freight company's route-quoting service ran smoothly on Claude Sonnet 4.6. An engineer pointed it at Claude Opus 5.6, left the rest of the Claude API request alone, and every call came back with a 400 error.

The cause is the thinking setting. The requests used extended thinking, the mode where `thinking.type` is `"enabled"` and `budget_tokens` fixes how much Claude may reason. Claude 4.7 and later models, Claude Opus 5.6 among them, return a 400 error for `"enabled"`. Claude Sonnet 4.6 accepts the value as a deprecated setting, which is why the problem surfaced only with the model switch.

The request has to move to adaptive thinking before the model changes. He removes `budget_tokens`, sets the type to `"adaptive"`, and controls depth with effort. The Python SDK arguments look like this, with the level to be chosen from his evaluations:

```python
thinking={"type": "adaptive"},
output_config={"effort": "high"},
```